Staging and production for a chess-lesson platform live in separate Google Cloud projects, each with a Google Kubernetes Engine (GKE) cluster. The developer wants only pods from the production project to be granted Claude API access through their Google identity.

With Workload Identity Federation (WIF), a federation rule matches the claims of the Google-signed token that is exchanged for a short-lived Claude API access token. A GKE token requested with `format=full` includes three additional claims: `google.compute_engine.project_id`, `google.compute_engine.zone`, and `google.compute_engine.instance_name`.

These claims can be referenced in the rule's `condition` matcher, which holds a Common Expression Language (CEL) expression. If production is `my-project`, the expression is:

```text
claims.google.compute_engine.project_id == "my-project"
```

Referencing these claims is how access gets scoped to a specific cluster or node pool. The rule should still match on `sub` and `email` as well.